`sessionStatusLine` ("Status line") is an object-type managed-configuration key in Claude Desktop on 3P, available since version 4.4212.0 and off unless set. It names a program that Claude runs on the user's device, as the signed-in user, and the first line the program prints is shown above the message box. The program runs when a session opens, when a turn ends or its result arrives, when the app regains focus, and when the model changes.